**Calling List Compliance Roles with curl**

List Compliance Roles, the Claude Compliance API endpoint that returns an organization's roles, can be called from a shell with curl. The command sends the Compliance API key as a Bearer token in the `Authorization` header and sets `anthropic-version` to `2026-10-21`:

```bash
curl https://api.anthropic.com/v1/compliance/organizations/$ORG_UUID/roles \
    -H 'anthropic-version: 2026-10-21' \
    -H "Authorization: Bearer $ANTHROPIC_COMPLIANCE_API_KEY"
```

`$ORG_UUID` stands for the organization's UUID, and `$ANTHROPIC_COMPLIANCE_API_KEY` holds the key.